# How to build on the beta browser use or computer use class in Anthropic's Python or TypeScript SDK

Developers who work with Anthropic's browser use tool or computer use tool can start from a class that the SDK provides. The Python SDK and the TypeScript SDK both ship such classes in beta, one per tool.

1. **Choose the class that matches the tool.** A project built on the browser use tool starts from the browser use class. A project built on the computer use tool starts from the computer use class.
2. **Subclass it.** A subclass is a new class that extends an existing one, so the developer's code builds on what the SDK class already does.
3. **Add one method per tool.** Each method drives the developer's own automation, which is either browser automation or desktop automation.
4. **For the browser, set URL and file policies.** The SDK applies the policies that the developer has defined.
5. **Provide an approval callback.** A callback is a function handed to the SDK so that the SDK can call it, and here the SDK calls the one the developer wrote.

With these pieces in place, the SDK runs the tool loop, meaning the repeated cycle of carrying out tool calls. The developer does not write that loop. In Anthropic's description, the code left to write is only the portion specific to the developer's own setup. Both classes carry beta status.